**Q: How do I stop plugin hooks on SSH hosts? Third-party Claude Desktop deployment.**

Set `allowManagedHooksOnly` to `true` in Claude Code's managed settings. Claude Desktop v7.37095.0 (2026-11-24) changed SSH plugin hooks in third-party (3P) deployments, and the effect of the key depends on where you set it:

- On an SSH host, it stops plugin hooks on that host.
- On a person's computer, it keeps plugins' `hooks` folders off SSH hosts and also stops those hooks on the computer itself.

Choose the host if the hooks should keep working locally. In either place, a new settings file needs `"parentSettingsBehavior": "merge"` to keep Desktop's policy:

```json
{
  "allowManagedHooksOnly": true,
  "parentSettingsBehavior": "merge"
}
```